Mei's deployment agent keeps most shell work isolated, but her container commands need to run outside that isolation. Her workaround has been switching the whole sandbox off for any job that builds an image.

The Python Agent SDK offers a narrower tool. In `SandboxSettings`, `excludedCommands` is a `list[str]`, empty (`[]`) by default, that names commands allowed to bypass sandbox restrictions:

```python
from claude_agent_sdk import ClaudeAgentOptions

options = ClaudeAgentOptions(
    sandbox={
        "enabled": True,
        "excludedCommands": ["docker *"],
    }
)
```

Excluded commands run unsandboxed automatically, without model involvement, so Mei's list makes the decision and the model never has to request an exception. That differs from `allowUnsandboxedCommands`, where the model asks to leave the sandbox and the request falls back to the permissions system. The details of when an entry applies are described under Claude Code's `sandbox.excludedCommands` setting.